**Q: Which model does the meeting-extraction example in the Claude Agent SDK email agent demo use? I figured it was haiku, since that's the default for listeners.**

It uses `"sonnet"`. You're right that the `model` option of `context.callAgent`, the method a listener uses to send a prompt to Claude, is optional and defaults to haiku for speed. The Meeting Request Extractor listener overrides that default in its TypeScript handler, next to its `prompt` and `schema`:

```typescript
model: "sonnet" // Better understanding for extraction
```

The code comment gives the reason for the choice: better understanding for extraction. The option accepts `"opus"`, `"sonnet"` or `"haiku"`. For comparison, the demo's AI Email Classifier listener passes `model: "haiku"` with the comment "Fast classification".